For blockchain accounting work in Claude Code, such as managing a ledger or analyzing transactions, TRES Finance (tres.finance) offers an official plugin called the TRES Finance plugin. Anyone who comes across it in Anthropic's anthropics/claude-plugins-community repository should note the deprecation warning there. The repository is due to be archived and later deleted, and its README sends users to claude.ai/plugins instead, advising a fresh install from there because plugins obtained through the old marketplace may stop loading.